For a quarterly review, Amara, a security analyst, wants a list of remote coding sessions that slipped past the company's rule against unsandboxed servers. So far she has been asking developers one by one to send screenshots.

Her company sets Claude Desktop's `sshHostSandboxUnavailable` to `refuse`, which stops SSH Code sessions on hosts where the policy's sandbox can't start. Some sessions still run, for example when Claude Code managed settings on the host replace the policy or loosen the sandbox. Those sessions can be found in the organization's collector: Amara looks for `refuse_set` on the sandbox event, which marks sessions that started under `refuse` and run without a confirmed sandbox. The event's `reason`, such as `overridden` or `unknown`, points her to the cause on each host.